**Q: How do I sign up for the self-hosted version of Claude Managed Agents? I can't see its docs.**

You request access to self-hosted Claude Managed Agents by contacting your Anthropic account team.

Before you do, check whether your company already has it. Access belongs to a Claude Console organization, so you might be a member of one that was already granted it. In that case, sign in to the Claude Console at https://platform.claude.com, switch to that organization, and reload the page that you were trying to read. If none of your organizations has access, the account team is the place to ask.